A developer at a regional bank has been asked to pull Zoom usage numbers into an internal dashboard. Before she writes any code, she wants to know where Zoom keeps its reporting calls and whether any of them change data.

The Meetings API reference in the Zoom plugin for Claude (`partner-built/zoom-plugin/skills/rest-api/references/meetings.md` in `anthropics/knowledge-work-plugins`) answers both questions. It lists 23 operations under the Reports tag of the Zoom Meetings API. Every one is a GET request, and every path begins with `/report/`. Paths are relative to the base URL `https://api.zoom.us/v2`, so a full request looks like this:

```
GET https://api.zoom.us/v2/report/daily
```

The file mirrors the official Zoom API Hub OpenAPI document. It advises checking each operation's API Hub page for the exact scopes before implementation, because scope names are defined per operation.